A university investigator planning a small, brief, low-risk study wonders whether she has to recruit outside experts to watch over the safety results.

The Section 10.6 guidance of Anthropic's clinical-trial-protocol skill (anthropics/life-sciences repository) calls such a panel a DSMB/SMC, a data and safety monitoring board or safety monitoring committee. It lists one as not required for low-risk, short-duration or small studies with internal monitoring. In that case oversight comes from internal monitoring by the medical monitor or sponsor, periodic safety review, and the institutional review board (IRB) at continuing review.

Her answer would change with a different design. The guidance lists a board as required for high-risk studies with mortality or morbidity endpoints, serious toxicities, vulnerable populations, blinded trials with interim analyses, large multi-site trials, and NIH-funded studies on a risk basis.